`settings-hipaa.json`, the example managed settings file for Claude Code in the anthropics/claude-code repository, pins `"$defaults"` in three auto mode lists: `environment`, `soft_deny`, and `hard_deny`. Auto mode is the mode in which a classifier reviews each action in place of a person. With the pin in place, a developer's own list adds to the built-in entries and can't replace them. The pin has a limit: a developer's `allow` entry can still override a `soft_deny` entry. The file's README therefore says that anything that must always be blocked belongs in `permissions.deny`.